The build file of a ferry operator's delay-announcement writer already listed `anthropic-java-bedrock`. When the company adopted Claude Platform on AWS, the Java developer expected that dependency to cover it, since both involve Amazon.

Claude Platform on AWS has a different artifact in the Anthropic Java SDK: `com.anthropic:anthropic-java-aws`, available in beta. It goes beside the base library at a matching version:

```kotlin
implementation("com.anthropic:anthropic-java:3.27.0")
implementation("com.anthropic:anthropic-java-aws:3.27.0")
```

The class to use is `AwsBackend`. Calling `AwsBackend.fromEnv()` picks up the workspace from `ANTHROPIC_AWS_WORKSPACE_ID`, and takes region and credentials from the AWS default chain. `AwsBackend.builder()` is the alternative way to construct it.

```java
AnthropicClient client = AnthropicOkHttpClient.builder()
    .backend(AwsBackend.fromEnv())
    .build();
```